`claude_project_id` and `claude_project_ids[]` differ by one letter but do separate jobs in the Usage and Cost Analytics API. Sent as `group_by[]=claude_project_id`, the singular name produces one row for each project. The plural, `claude_project_ids[]=claude_proj_...`, is a filter that keeps only the projects named. IDs for the filter can be copied from the `claude_project_id` field of a report row. An upgraded project needs a filter entry for each of its IDs. Both belong to the `analytics-usage-cost-2026-08-24` beta.